**Q: My understanding is that if a big task keeps giving flaky results you split it up, and if the model invents things you tell it that admitting ignorance is fine. Is that what Anthropic recommends?**

That matches Anthropic's guide "Best practices for prompt engineering for 2026." When a task is too complex and the results are unreliable, the guide says to break it into multiple prompts, a technique called prompt chaining, in which each prompt's output feeds the next instruction. Each prompt in the chain should do one thing well. The guide notes that chaining increases latency because it takes multiple API calls.

For made-up information, its fix is to explicitly give the AI permission to say "I don't know" when it is uncertain.